Claude in Chrome makes anything with a browser interface scriptable, including web apps behind a login and tools that a team built for itself. Scriptable here means that the user describes the steps in plain language and Claude carries them out in the browser. A sample request is:

"Open the procurement system, find every PO from our top ten suppliers in Q3, and pull the line items into a spreadsheet."

The condition is that the user is already signed in, since Claude can't log in to a tool on the user's behalf.